An "append" or "add" action is the wrong way to inject the `Anthropic-Allowed-Tenant-Ids` header for Claude for Government tenant restrictions. A proxy that only appends leaves the client's incoming header in place. Ordinary traffic still works, so the misconfiguration is not obvious. A client that supplies its own value can then reach the server with both values. Depending on how the appliance merges the two, that either bypasses the restriction or makes that client's requests fail. Most secure web gateway products offer a distinct "set" or "overwrite" action that removes and replaces in one step, and administrators should use it.